**Q: First protocol here. What counts as an "objective" in the clinical-trial-protocol skill's FDA template, and how do I phrase one?**

The FDA clinical protocol template in Anthropic's anthropics/healthcare repository defines an objective as the purpose for performing the study, in terms of the scientific question to be answered. Write each one as a statement of purpose, using wording such as "to assess", "to determine", "to compare" or "to evaluate". Include the general purpose, the specific purpose, or both. The template's examples of general purposes are efficacy, effectiveness and safety. Its examples of specific purposes are dose-response, superiority to placebo, and the effect of an intervention on disease incidence, disease severity or health behavior.